A nonprofit's volunteer developer wants an agent to update dependency versions in the repository behind its donation website. He borrows the example agent from the hosted Managed Agents GitHub guide and points it at the nonprofit's self-hosted Claude Managed Agents server, expecting it to work unchanged.

Two server settings come first. To let sessions work in a Git repository, a self-hosted Claude Managed Agents server must allow the Git host in its settings. The borrowed example adds a second requirement: that agent also needs `api.githubcopilot.com` on the allowlist for MCP servers, the server's list of MCP hosts that agents may connect to. Allowing the Git host alone doesn't cover the example agent. If someone else administers the server, he asks them to make both changes before he starts a session.